Ingrid leads developer tooling at a publishing company. She hasn't yet chosen which plugins should be able to send messages into Claude Code sessions, and for now she wants to approve none of them.

These are channel plugins, and the managed-only setting `allowedChannelPlugins` controls which ones are permitted. Leaving it unset doesn't achieve her goal, because Claude Code then uses the default Anthropic allowlist. An empty array blocks every channel plugin:

```json
{
  "channelsEnabled": true,
  "allowedChannelPlugins": []
}
```

One exception remains: a user can still load a channel plugin with the `--dangerously-load-development-channels` flag, and the empty array doesn't block a plugin loaded that way.

The array applies once channels pass the `channelsEnabled` gate. On Team and Enterprise plans, and on Anthropic Console accounts with managed settings, that means `channelsEnabled: true`, as in her `managed-settings.json` above.